The administrator of a plant's maintenance software is asked to let Claude help with breakdowns. Her first question is whether it will start closing or editing work orders by itself.

Under the `breakdown-to-next-report` skill in Anthropic's Claude for Manufacturing plugin, it does not. The diagnosis is advisory throughout, and nothing in the skill writes to a system. The output is a draft that the technician applies, never an automatic ticket update. The skill gives its reason: the write scope of a CMMS (computerized maintenance management system) connector for closing or updating work orders is unconfirmed, and Limble's is not public. When a CMMS connector is connected, the skill reads it for assets, history and PM (preventive maintenance) plans. The diagnosis is never written back to a ticket.